A confidential client and a public client differ in what they send to identify themselves when signing in with Claude (beta). The confidential client's back end authenticates the app with either a client secret or a client assertion, which is a signed JWT (`private_key_jwt`). The public client sends no credential at all and therefore skips the client authentication setup. Only the confidential type can add Linked billing.